An integration engineer at a machine shop wants to know where her plant's sourcing data gets its shape: what is saved when a vendor answers, and what is saved when purchasing picks a winner. The claude-for-manufacturing plugin, in the anthropics/claude-plugins-official repository on GitHub, settles both in one file, `shared/contracts/supplier-bid.md`, at contract version 1.

The file is a handoff contract, which defines the shape that one skill emits and another consumes. The plugin keeps its contracts separate from either skill because a contract owned by its producer drifts toward whatever the producer found convenient.

This contract covers two records. The supplier bid captures a supplier's response, and the selection record captures the buyer's decision. Each record is written whole at its own emit time: the bid when it is ingested, and the selection record when the buyer states a choice.